Closing the books, refreshing the cash forecast and publishing the results can be run as one sequence in Anthropic's small-business plugin (repository anthropics/knowledge-work-plugins on GitHub). Reconciliation against each connected payment processor and the profit-and-loss narrative come from month-end-prep. The 30/60/90-day forecast, rebuilt on the numbers just closed, comes from cash-flow-snapshot. Publication and distribution of the close packet fall to report-builder. The skill that links these three in that order is called close-month.